# How Claude Code runs a status line on Windows

The status line is a bar at the bottom of Claude Code that shows whatever a configured shell command prints. The command is the `command` string of the `statusLine` setting, and on Windows the shell that runs it depends on what is installed. With Git Bash installed, Claude Code sends the command through Git Bash. Without Git Bash, it uses PowerShell.

That routing affects how paths must be written. Git Bash reads an unquoted backslash as an escape character, so `C:\Users\username\script.mjs` arrives at the script runner with its separators removed. The command then fails, and no error is shown. Paths in `command` should therefore use forward slashes. The `~` shorthand is also accepted and expands to the Windows home directory.

Two configurations follow from these rules. The first runs a PowerShell script by invoking `powershell` explicitly, which works under either shell:

```json
{
  "statusLine": {
    "type": "command",
    "command": "powershell -NoProfile -File C:/Users/username/.claude/statusline.ps1"
  }
}
```

The second points straight at a Bash script, and it applies when Git Bash is installed:

```json
{
  "statusLine": {
    "type": "command",
    "command": "~/.claude/statusline.sh"
  }
}
```

Claude Code passes session data to the script as JSON on stdin. This Bash script extracts two fields with `grep` and `cut`, then trims the working directory to its last segment, whether the separators are slashes or backslashes:

```bash
#!/usr/bin/env bash
input=$(cat)
cwd=$(echo "$input" | grep -o '"cwd":"[^"]*"' | cut -d'"' -f4)
model=$(echo "$input" | grep -o '"display_name":"[^"]*"' | cut -d'"' -f4)
dirname="${cwd##*[/\\]}"
echo "$dirname [$model]"
```